**Tagging `ant` traffic with team and environment headers**

Suppose a gateway between the `ant` CLI and the Claude API expects `X-Team` and `X-Environment` on requests. Running the latest `ant`, list each `Name: value` pair on its own line in the `ANTHROPIC_CUSTOM_HEADERS` environment variable, and add `--debug` to see what goes out. This does not work on Claude Models on Google Cloud (Anthropic managed), where the variable is ignored and custom headers are unavailable.

```bash
ANTHROPIC_CUSTOM_HEADERS="X-Team: docs
X-Environment: staging" ant --debug models list
```